**Get File Metadata on Microsoft Foundry**

On Microsoft Foundry, Claude's beta Get File Metadata endpoint authenticates with an `api-key` header that holds the Foundry API key. The hostname starts with the Foundry resource name and continues with `.services.ai.azure.com`, and the path has an `/anthropic` prefix before `/v1/files/$FILE_ID`. The example request also sends `anthropic-version` set to `2026-10-21`.

```bash
curl https://$ANTHROPIC_FOUNDRY_RESOURCE.services.ai.azure.com/anthropic/v1/files/$FILE_ID \
    -H 'anthropic-version: 2026-10-21' \
    -H "api-key: $ANTHROPIC_FOUNDRY_API_KEY"
```